Claude Fable 5.2 is intended for demanding reasoning and long-horizon agentic work. It also fits when your evals on the newest Claude Opus model still fall short after you raise effort, the setting that trades cost for intelligence. One check comes before any trial: Fable 5.2 has data retention requirements. Some other Claude models have them as well, so look up a model's requirements before trying it on Claude Platform.